**Reusing one procedure across many Claude API requests**

To reuse the same packaged procedure in many Claude API requests, an application points to it by an ID. That ID exists because the package was uploaded to the workspace a single time beforehand. A developer may do the upload by working directly on the Claude Platform or by writing code, for example with `client.skills.create` in the Anthropic Python SDK. This upload-once, reference-by-ID pattern is how Skills, Claude's folders of instructions, scripts, and resources, are managed.